**I've never built a site before and I want to try Website Generator by B12 in Claude. What do I need to have ready before I start?**

You need two things. The first is a name for your project or business. The second is a description of what you want built, and the plugin's Claude marketplace listing gives goals and structure as examples of what that description can cover. For instance, someone opening a bakery might give the bakery's name, say the goal is to show customers what it sells, and outline a structure with a home page, a menu page and a contact page. According to the listing, Website Generator by B12 uses AI to create a website or web app, starting from that name and description.